The `due=` field in the `/legal-clinic:deadlines --add` block gets a date from the client-intake skill of Anthropic's claude-for-legal legal-clinic plugin only when the triggering document states one, such as a hearing date on a summons, an ICE check-in date or a renewal deadline on a protective order. Computed or jurisdictional deadlines (response deadlines, statutes of limitations, notice windows under a specific rule) keep this marker:

```
[VERIFY — student + supervisor compute]
```

The deadlines skill does not compute dates, so the student and supervisor do the math and update the entry.